**Quicker output from the model already in production**

A team has tuned its prompts around one Claude model and doesn't want to switch to a smaller one or lower the effort level, since a lower level trades away some capability. It does have room in its budget. The Claude API option that matches this position is fast mode, which a request selects with the `speed` field. It keeps the model unchanged and buys faster output with extra spending, and that is why it comes ahead of the other tradeoffs in the order of testing.